A backend developer named Tom saw Claude Code fail to read an artifact with "proxy refused the connection: HTTP 403", and he assumed the server holding the artifact had rejected him. He began checking whether he had access to the artifact itself.

That was the wrong place to look. Claude Code loads artifact content from `*.frame.claudeusercontent.com`. With a proxy configured in `HTTPS_PROXY` or a related variable, its first step is a `CONNECT` request, which asks the proxy to open a tunnel to that host. The status in the message is the proxy's reply to this `CONNECT`. Since the proxy said no, none of the traffic got through to the artifact host, and the host sent no answer at all. Tom's investigation belongs with the proxy: its credentials, its allowed hosts, or its logs, depending on the status.